**One request shape whether the mode is on or off**

Apart from the growing conversation, the orchestrator's request stays constant when the fan-out mode toggles in Anthropic's orchestration-mode example for the Claude API (Python SDK, `claude-opus-5-6`). It always carries 64000 as `max_tokens`, the same top-level `system` text, the Workflow and bash tools, a per-request timeout, and an effort level set at the top level through `output_config`, which needs no beta header. A fixed `system` field keeps the cached prefix intact. The call is streamed with `client.messages.stream` and collected using `stream.get_final_message()`.

```python
with client.messages.stream(
    model="claude-opus-5-6",
    max_tokens=64000,
    system=SYSTEM_PROMPT,
    output_config={"effort": "xhigh"},
    tools=[WORKFLOW_TOOL, BASH_TOOL],
    messages=messages,
    timeout=REQUEST_TIMEOUT_SECONDS,
) as stream:
    response = stream.get_final_message()
```